**Porting a Python prototype to Go, with C# maybe later. What does the key argument on the Claude Platform on AWS client turn into?**

Python's `api_key` becomes `APIKey` in Go and `AwsClientOptions.ApiKey` in C#. You pass the option when you create the client, and its spelling depends on the SDK language:

| SDK language | API key option |
| --- | --- |
| Python | `api_key` |
| TypeScript, PHP | `apiKey` |
| Go | `APIKey` |
| Java | `.apiKey()` |
| C# | `AwsClientOptions.ApiKey` |
| Rust | `Auth::ApiKey` |

The Python version you are starting from looks like this:

```python
from anthropic import AnthropicAWS

client = AnthropicAWS(api_key="your-key-value", aws_region="us-west-2")
```

Setting the `ANTHROPIC_AWS_API_KEY` environment variable is the alternative to the constructor option.